`call failed` log lines carry a `status` value, which is the inference provider's answer to a self-hosted Claude Managed Agents server. Search for them when a risk detection check fails again after a retry. The retry comes first: on "Failed" or "Last check didn't finish", click **Run check** or wait for the next check, because a server shutdown during a check is enough to fail it. For repeat failures, also confirm that the server's inference credential can call `claude-haiku-5-5` and that you've met the provider's requirements.